**The benchmark Claude drafted for me uses invented examples. Must I replace them with my real material, and is there a catch?**

It's optional, though real material from your work makes the results mean more. You can swap one input or all five. Claude Academy's beta course "AI Fluency for Scientists" gives this prompt for the chat where the benchmark was drafted:

```
Replace the input for item [the item number] with this real one, and update what a passing answer looks like:

[your real input, pasted as text]
```

The catch: the benchmark gets saved as a skill, and whatever you paste is saved in that skill. Use only material that your own rules for sharing data with AI allow.